**Reading a failure at the 5-minute or 10-minute mark in a Java log**

Elapsed time can hint at which built-in limit ended a Claude API call made with the Anthropic Java SDK. A non-streaming request that gives up at 10 minutes has reached the default timeout for that kind of request. A stream that had begun and then failed after 5 minutes of receiving nothing has reached the default no-data limit for streams. These figures hold when the application has not configured timeouts of its own.